**`claudeCode.contextUsageThreshold` in VS Code**

`claudeCode.contextUsageThreshold` is a Claude Code setting in VS Code that affects the context usage indicator. Version 2.1.361 (January 6, 2027) changed the indicator in the new look to show from the first reply. Setting `claudeCode.contextUsageThreshold` to 50 brings back the behavior that the indicator had before this release.